Three jobs landed on Derek's desk in one week. As office manager for a landscaping firm, he had to dress a booth for a regional home show, find thank-you presents for staff and longtime clients, and get the crew into matching clothes.

VistaPrint's plugin listing in the Claude marketplace describes help with all three. For events, VistaPrint says it can help a business prepare with signage and displays. For presents, it says it can help create gifts and giveaways for both employees and customers. For clothing, it says it can help outfit a team with custom apparel, and the examples it gives are branded t-shirts, polos, sweatshirts and jackets.

Since the booth, the gifts and the crew's clothes each match one of VistaPrint's stated uses, Derek could begin at claude.com/marketplace/plugins/vistaprint and select "Add to Claude."